**Q: Moving a service over to Amazon Bedrock's Messages API endpoint. Can I pass `claude-opus-4-8` as the model, bare?**

Add the provider prefix first. On `bedrock-mantle`, the endpoint through which Claude in Amazon Bedrock serves the Messages API, every model ID starts with `anthropic.`. Claude Opus 4.8 is `anthropic.claude-opus-4-8`, and Claude Fable 5.1 is `anthropic.claude-fable-5-1`. The prefixed string is what goes in the request's `model` field. In Python:

```python
from anthropic import AnthropicBedrockMantle

client = AnthropicBedrockMantle(aws_region="us-east-1")

message = client.messages.create(
    model="anthropic.claude-opus-4-8",
    max_tokens=1024,
    messages=[{"role": "user", "content": "Hello, Claude"}],
)
```

The request body otherwise has the same shape as a Claude API request.